# Contract Reasoning in the Claude for Healthcare Plugin

Claude for Healthcare is Anthropic's plugin for healthcare work, published in the GitHub repository anthropics/healthcare. Among its skills is Contract Reasoning, found at `skills/contracts` and aimed at payers and providers. It takes a question in plain English, such as "which of these contracts let the buyer terminate for convenience, and on what notice?", and answers it across a whole corpus of contract documents with verified citations. The plugin as a whole is experimental. It is offered as-is for evaluation against test or sandbox systems, has not been validated for clinical use, and should not drive patient-care or coverage decisions unless a qualified person reviews the result.

The skill does not start reading for an answer the moment a question arrives. The session first converts the question into a research brief and presents a plan, which states how it understood the question and what it intends to read. It then waits for the user's go-ahead, and this is the only pause in the process. Once the user confirms, the reading proceeds silently. The reply appears in chat with the judgment calls listed first, followed by the answer, in which a quote backs each claim.

Underneath sits a local MCP server that is shipped inside the plugin at `servers/documents/src/index.mjs`. This server runs on the user's machine, owns both the database and document extraction, and carries every read and write through its typed tools. It makes no network calls of its own, with one caveat: the OCR in liteparse, the extractor used for scanned pages, downloads a tesseract language file the first time it runs.

Today the skill is single-user and local-only. Contracts have to be on the local filesystem of the machine that runs the server. Its README lists MCP connectors and other data-access patterns as planned.